Marisol maintains a small invoicing library, and an automated reviewer has flagged a rounding behaviour that she knows is intentional. She wants to set the flag aside and wonders whether she may, since she wrote the pull request herself.

She can. Her repository runs the pull request review crew, the `pr-review-crew` quickstart in anthropics/claude-quickstarts, where Claude agents review pull requests and give each finding a name such as B2. Anyone with write, maintain or admin access, as GitHub reports it, may dismiss a finding, and that includes the author. She posts a comment whose first line is the command, the finding's name and a reason:

```
/crew dismiss B2 The rounding here is intentional.
```

Bots cannot dismiss findings. Neither can people who have only read or triage access to the repository.